**Q: A colleague told me that with Zoho Books the cash forecast isn't a ledger projection, and that I may have to supply our fixed costs myself. True?**

Your colleague is right. The cash-flow-snapshot skill in Anthropic's small-business plugin notes that Zoho Books offers it no bill object and no cash-flow report.

Two things follow. Recurring fixed costs come either from the owner or from recurring expenses. And the forecast is built from invoice due dates and purchase-order expected dates rather than from a ledger projection.

The skill tells Claude to say so in the sources line, the part of the output that lists what the forecast was built from.